**I'm new to Claude Tag. What actually happens between someone asking for a chart of last week's signups in a Slack channel and the answer showing up? Where does the work run?**

A channel task begins in your Slack workspace, either when a user tags Claude or when a scheduled task starts. When someone tags Claude, the task gets a session in a thread under that message. The work itself runs in a sandbox, an isolated working environment built for the thread, with one sandbox per thread. Inside it Claude reads files, writes documents and runs code. If it needs something external, such as a data warehouse query, that request leaves through Agent Proxy, the sandbox's network boundary. The result then posts back to the thread as Claude.